**The four steps of the MCP step-up authorization flow**

The step-up authorization flow lets a Model Context Protocol (MCP) client obtain an access token with more scopes after a scope-related error. In the 2026-07-28 authorization specification it has four steps:

1. Parse the error information.
2. Determine the required scopes.
3. Initiate authorization, or re-authorization, with the scope set from step 2.
4. Retry the original request with the new authorization, no more than a few times.